`copy()` in the Python `anthropic` SDK v2, and `with_options()` alongside it, treat a credential argument as a replacement. The kinds don't have to match, so a token can displace an API key or a profile.

```python
token_client = client.copy(auth_token=token)
```

If the old credential's config or profile supplied a base URL and headers, those are dropped with it, and the new credential's values apply to Claude API requests. A base URL that your code passed explicitly is kept.